Tomasz teaches the AI Fluency Framework to three very different groups: evening-class adults, engineering undergraduates and a team of working editors. He reuses one slide deck for all of them, and it fits none of them well.

Lesson 1 of Claude Academy's course on teaching AI Fluency gives him alternatives. It presents four approaches, each a different entry point suited to different student contexts and learning objectives:

- **Linear:** moving step by step from Delegation through Description and Discernment to Diligence, the framework's four competencies.
- **Non-linear:** starting anywhere and moving flexibly between competencies.
- **Focused:** a deep dive into a single competency.
- **Two-loops (loop-based):** teaching the framework as nested strategic and tactical processes.

Tomasz can pick a separate approach for each group, matched to that group's readiness, available time and learning goals.